Halfway through a budget call, an events coordinator needs a figure and doesn't want to stop the conversation to dig for it. She also wants to know who will see the reply if she asks for help.

With Claude Meetings, Anthropic's beta feature that puts Claude on video calls as a participant, she has two ways to ask during the meeting: out loud or in chat. By default, Claude answers in writing. An answer posted in the call's chat is visible to everyone on the call, so she should expect her colleagues to read it too. In Anthropic's example, someone asks what last year's event cost; Claude asks for that person's approval to look it up, posts it in the meeting chat and compares it to the current plan.